**I connected Microsoft 365, so Claude should see all the Word files on my laptop now, right? It can't find a report that's sitting on my desktop.**

No, the Microsoft 365 connector finds documents stored in SharePoint or OneDrive. A file that exists only on your computer is out of its reach, so make sure the report is stored in one of those services. SharePoint needs a work or school account, while a personal account connects OneDrive.

Also confirm that you can open the document directly in Microsoft 365. Claude's access is delegated, meaning that it acts on your behalf and can read only what your own Microsoft 365 account can already read.